Paying 25% more per question for no measurable score change is what happened to Claude Sonnet 5.5 in one Anthropic test, and Claude Haiku 5.5 paid 12% more for the same outcome. Both ran at default effort on the 198 questions of GPQA Diamond with the option of asking Claude Opus 5.5 for advice. Neither model asked even once, and the system prompt contained no request that they do so. The option they left unused was the advisor tool, the beta feature that lets an executor model escalate to a stronger one.